Monday mornings are slow for a property-maintenance bot that turns tenant messages into work orders. The developer has rewritten the prompt twice with no effect. Part of a Claude API task's time is spent outside the model: tool execution, the network, queues, a compaction, a rate-limit retry and the application's own processing. These make up the last term of the approximate equation:

task time = calls × time to first token + output tokens ÷ output speed + everything else

Spending less time outside the model is one of the five ways to shorten a task. The developer logs how long each message sits in his job queue, how long the vendor lookup runs and how often a request is retried after a rate limit. He then times any fix beside the current setup in one run, because latency varies with traffic load and time of day.